Remote participants' video should not be expected to appear on its own in a Zoom Video SDK app. The app needs code that handles user join/leave events and peer video state changes, attaching or detaching each participant's video as those events arrive. The Video SDK 5-Minute Preflight Runbook, included in the partner-built Zoom plugin in Anthropic's `knowledge-work-plugins` repository, calls this an event-driven attach/detach flow and lists it as the rendering pattern to confirm.